A university lab manager, Priya, pasted a three-page onboarding memo into a message meant for all researchers using Claude Desktop on 3P (third-party mode). Nobody saw anything.

The key she used, `organizationAnnouncement` (since version 5.1231.0), shows nothing when its text is invalid or too long, and the log says why. Two attributes are required. The `title` is one line of plain text, up to 80 characters. The `body` is Markdown, up to 1,000 characters, with paragraphs, bold, lists and links; anything else shows as plain text or is left out. Links are written `[words](address)` with an `http` or `https` address.

Priya can shorten the memo and link to the full version:

```json
{
  "organizationAnnouncement": {
    "title": "New researcher onboarding",
    "body": "**Start here:** read the [full memo](https://example.com/onboarding)."
  }
}
```